Only the payments team's AWS account has access to one particular Claude model. The administrator, Aisha, wants that team to use it without developers elsewhere landing on it and seeing failed requests.

In the Claude apps gateway, the payments account is an upstream (an inference destination) named `bedrock-payments`, limited by `groups: [payments-eng]` to that identity provider group. Aisha lists the model in the `models` section of `gateway.yaml` under a custom `id`, meaning one that isn't a built-in Claude model ID, and gives it an `upstream_model` map with `bedrock-payments` as its only key. A custom ID skips the upstreams absent from that map, so it goes to the payments upstream alone.

She also checks whether the gateway offers the same model under its built-in ID. If it does, other developers can start on that model by default, and their requests can fail. `groups` requires Claude Code v2.1.314 or later on every gateway replica.